Features that arrive too fast to follow, and team training that goes stale almost as soon as it is written, were complaints some small business owners brought to Anthropic. Many owners in the same rooms were daily users of Claude chat who had never tried skills, connectors, or Claude Cowork. Lina Ochman, Head of U.S. SMB at Anthropic, reported these observations in September 2026 from the Claude SMB Tour, a series of workshops more than 1,000 owners and operators attended.